**How many rounds of revision a skill needs**

A noticeable gain in quality is available after just one round of trying a skill on real work and updating it from what happened. For a complex domain, repeating the round several times often pays off further. In Agent Skills authoring, each such round is called a pass of execute-then-revise.